Claude Models on Google Cloud (Anthropic managed) identifies the workspace for a request through the base URL. Access is handled at a broader level: identity and access management (IAM) roles are granted on the Google Cloud project. As a result, a role given to a person or service applies to every workspace that the project contains, whichever one the base URL of a request happens to name.